**I assumed that adding an MCP server was enough for my agent to use it. Claude sees the tools but never calls them. What did I miss?**

Probably the permission. In the Claude Agent SDK, when Claude sees an MCP (Model Context Protocol) server's tools but doesn't use them, check that you granted permission through `allowedTools` in TypeScript or `allowed_tools` in Python. The wildcard pattern `mcp__servername__*` auto-approves calls to tools from that server. Replace `servername` with the name you gave the server.

In TypeScript, inside the `query()` arguments:

```typescript
options: {
  mcpServers: {
    // your servers
  },
  allowedTools: ["mcp__servername__*"]
}
```

In Python:

```python
options = ClaudeAgentOptions(
    mcp_servers={
        # your servers
    },
    allowed_tools=["mcp__servername__*"],
)
```